**With normal tools Claude fills in arguments. Where do I see the question it asked the advisor?**

There is no question to see. When the executor model (the one handling your request) consults the advisor tool, a beta feature of the Messages API, the assistant's `content` receives two blocks in order. The first marks the call:

```json
{"type": "server_tool_use", "id": "srvtoolu_abc123", "name": "advisor", "input": {}}
```

An `advisor_tool_result` block follows with the outcome. The `input` object is empty on every call, so it gives the executor no channel for handing anything to the advisor model. The executor only signals when advice is wanted, and the server builds the advisor's view from the conversation transcript.